Missed nuance or a wrong severity level in a Claude contract review Project can repeat across hundreds of reviews unless it is caught early. Past work offers the benchmark, because the associates' handling of an NDA (non-disclosure agreement) is already known. Before launch, feed 3-5 previously reviewed NDAs into the Project, note the differences, and adjust the custom instructions. This calibration with real documents should happen after setup and ahead of live use.